**Q: A colleague told me the Clear Street Studio connector for Claude has margin tools, including one for simulation. Is that true, and what are they called?**

Your colleague is correct. The Clear Street Studio connector lists five margin tools, each carrying the `studio-public-api.` prefix:

```
studio-public-api.get_regt_margin
studio-public-api.create_regt_margin_simulation
studio-public-api.get_portfolio_margin
studio-public-api.get_portfolio_margin_details
studio-public-api.get_market_maker_margin
```

The one with "simulation" in its name is `create_regt_margin_simulation`, and it is the only margin tool that begins with `create_`; the other four begin with `get_`. The connector's listing in the Claude marketplace describes the connector as read-only, unable to place orders, move cash or change accounts.